# A conversation about a usage report that didn't match the tags

*Two colleagues discuss project tags, a beta feature managed through the Claude Admin API (beta header `ce-project-tags-2026-10-09`). A tag pairs a tag key, such as `team`, with a value on a project, and reports show usage under that value.*

**Amara:** I moved a project from `research` to `platform` before lunch, and the report still says `research`. Did the update fail?

**Jun:** Not necessarily. After a tag changes, reports can keep the previous value, or show none, for a while. Since your change is recent, look again later.

**Amara:** And if it's still wrong then?

**Jun:** Three explanations remain. The usage may have come before the tag. The usage may have no project. Or the project may have been upgraded.

**Amara:** There's a second oddity. Another project has `team` but lacks `region`, and I meant to set both.

**Jun:** How did you send them?

**Amara:** Together at first. That returned a `400` with an `error_code`, but it didn't name the bad tag, so I split them up.

**Jun:** Splitting was right. Those errors don't identify the tag at fault, and sending one tag per request is how you find it. The catch is that each request the API accepts takes effect. Your `team` request was accepted and your `region` request was rejected, which left the project with only some of its tags.

**Amara:** So that gap isn't report delay.

**Jun:** No. Waiting can resolve a recently changed tag, but `region` was never set. Fix whatever its `error_code` points to and send it again.